**Q: My understanding is that context editing on the Claude Developer Platform means I go in and prune old tool output by hand. Is that right?**

No, the clearing is automatic. When an agent approaches token limits, context editing clears stale tool calls and results from within the context window, and it preserves the flow of the conversation while doing so. An agent that keeps executing tasks and accumulating tool results has the stale content removed as it goes.

Anthropic claimed two benefits when it introduced the feature on September 29, 2025. Agents can run longer without manual intervention. Effective model performance also increases, Anthropic said, because Claude focuses only on relevant context.